A project-management assistant reaches its team's task board through an MCP server and also uses web search. Its code builds the first Claude API request with the full configuration but sends only the message history afterward. The follow-up fails with `was found without a corresponding ... block`.

That error means that a server tool is waiting to run (its `server_tool_use` or `mcp_tool_use` block has no result block) and the new request prevents it. Look at how the message ends. If it ends with ``but no `<name>` tool was provided``, where `<name>` is the tool's name, such as `web_search`, or with `is not available after the last message`, the request no longer defines the tool. Send the same `tools` array as before. For an MCP tool such as the task board's, also send the same `mcp_servers`.